**Q: If two options on a multiple-choice item both turn out to be arguable, I'd expect the k12-check-for-understanding skill to just delete the extra one. Is that its first move?**

Deleting comes second. Gate A of this skill, from Anthropic's anthropics/k12-teacher-skills repository, has Claude write the strongest case for every choice and count how many cases survive. Exactly one survivor means the item passes. Two or more means the item is unanswerable as written, usually because the key (the intended correct answer) rests on a property that the stem, or question text, never named. The repairs have a fixed order: first, name the property in the stem and keep the distractor, meaning the intended wrong choice; second, remove the choice.